The Zoho People MCP connector, which lets AI assistants work with HR data using natural language, covers five areas according to its Claude Marketplace listing. It can manage employee records, attendance, leave, timesheets and HR-related information. The first four are specific categories of workforce data, while the fifth is a general heading that the listing uses for HR information.